**How do I wire Claude Platform on AWS into a Java app that already builds an `AnthropicOkHttpClient`? Does the dependency version matter?**

Keep the same builder and give it an AWS backend:

```java
import com.anthropic.aws.backends.AwsBackend;

var client = AnthropicOkHttpClient.builder()
    .backend(AwsBackend.fromEnv())
    .build();
```

For this, add the `com.anthropic:anthropic-java-aws` artifact. It sits beside `anthropic-java` in your build and does not replace it. The version does matter: declare both artifacts at the same version, and bump them together when you upgrade.

Since this setup reads from the environment, set `AWS_REGION` and `ANTHROPIC_AWS_WORKSPACE_ID`; Claude Platform on AWS has no default for either value. Requests then use bare model IDs such as `claude-sonnet-5-6`, without Bedrock's `anthropic.` prefix.